When only a time window of a Claude Enterprise chat is needed, the Claude Compliance API can bound the messages by creation time or by update time. Four suffixes express the bounds: `gt`, `gte`, `lt` and `lte`, attached to `created_at` or `updated_at` (for example, `updated_at.lt`). Sort direction is chosen separately with `asc` or `desc`, the values of the `order` parameter. The Get chat messages endpoint, `GET /v1/compliance/apps/chats/{chat_id}/messages`, accepts all of these.